Nothing but an empty list comes back when a developer of a bird-sighting logbook agent looks for the place where his agent's commands ran. He suspects a crash, because several minutes ago the agent answered normally.

An empty list is normal at that point. On the Docker Compose development stack of self-hosted Claude Managed Agents, tools run in a sandbox container that exits about a minute after a turn ends. The next message in the session starts a new container.

To catch one while it is alive, he returns to the chat and sends this request again:

```text
Run `hostname` with the bash tool and tell me the output.
```

While the agent is replying, he lists the sandbox containers in the terminal he keeps for `docker compose`:

```bash
docker ps --filter label=cma-server.sandbox
```

The list now shows the container that the agent reports, with a name starting with `cma-sandbox-`.